An online hardware store extracts product specifications from supplier sheets. The developer defined `specs` as an object and named no keys, hoping Claude would fill in whatever each sheet offered. The field comes back as `{}`.

With structured outputs on the Claude API, a field that returns as an empty object has two fixes. If the keys are known, list them in the schema, for example weight, material and voltage. If they aren't known in advance, use an array instead.

Drills and paint share few attributes, so the array suits this store. One way to apply it is to make `specs` an array whose items each hold a name and a value, using an item schema like this:

```json
{
  "type": "object",
  "properties": {
    "name": {"type": "string"},
    "value": {"type": "string"}
  },
  "required": ["name", "value"],
  "additionalProperties": false
}
```